A publishing house wants an internal directory page showing its Claude groups and roles. The developer reaches for an admin key made in the Claude Console, and the call fails with 403 `permission_error`.

In the Claude Compliance API, the organizations, roles, groups, effective-settings and Security posture endpoints accept the scope `read:compliance_org_data` or the read-only audit scope `read:org_audit`. A key with neither gets a message of this form:

```text
Missing required scopes. Got: ['read:compliance_user_data'] Needed one of: ['read:compliance_org_data', 'read:org_audit']
```

A Console Admin API key (`sk-ant-admin01-...`) created on the Admin keys page can't hold `read:compliance_org_data`, so it can't read organization metadata. The other common cause is a Compliance Access Key (`sk-ant-api01-...`) created without that scope, which cannot be added later. Both cases have the same fix: create a new Compliance Access Key with `read:compliance_org_data` selected.